Someone who has tools for an agent and wants to evaluate them can start from evaluation task files and run agent evaluations on the tools independently and in parallel. The Claude Cookbook includes a recipe for this workflow among its Evals material. Dated September 2025 and authored by Anthropic, it is called "Tool evaluation."